**What exactly does the Rotate token button do to traffic that's in flight on an MCP tunnel?**

It leaves existing connections up. On the tunnel's detail page in the Claude Console, **Rotate token** invalidates the current tunnel token (the secret your tunnel stack dials in with) and issues a replacement, but cloudflared connections that are already established are not severed.

That behavior allows a simple sequence:

1. Click **Rotate token**.
2. Redeploy the tunnel stack with the new value.
3. Let the old connections drain.

Rotating requires the admin role in your organization, and the rotation is recorded in the Compliance API activity log. MCP tunnels on Claude Platform are a research preview feature.